One million input tokens plus one million output tokens can cost $24, $48, or $96 USD on Claude Fable 5.2 or Claude Mythos 5.2, depending on how the request runs. The $48 total is the standard rate of $8 input and $40 output. The $96 total comes from $16 input and $80 output, the fast mode rates. The $24 total comes from $4 input and $20 output, which are the batch processing rates.